PocketSmith Complete Access is a connector, listed in the Claude marketplace, that links Claude to PocketSmith, a personal finance software product. According to PocketSmith's listing, it gives Claude full secure access to the user's live PocketSmith data so that the user can work with their finances in plain language. The headline uses are searching and categorising transactions, tracking budgets, analysing spending trends, forecasting net worth and monitoring cashflow.